**Matching a non-string JWT claim in a Claude API federation rule**

If the claim you want to test is a top-level string and an exact value is enough, list it in the `claims` map of the federation rule's `match` object. A claim of any other type cannot be matched there, and neither can logic beyond what the structural fields express. For those cases the Claude API offers a CEL expression with four limits: a boolean result, `claims` as the only variable, at most 4096 characters, and no constant-true expression (`true` yields a 400). That expression goes in `match.condition`.